**Q: How does a grades 9–12 science lesson from Anthropic's planning skill wrap up?**

It ends with a Formative Check. In the `k12-lesson-plan-creation` skill, high school students go back to their opening quick-write, the initial explanation they wrote independently during the Launch Phenomenon phase, and assess it themselves. The prompt is: "What in your original explanation was correct? What was incomplete or wrong? What specific evidence revised your thinking?" The self-assessment therefore covers three things: what held up, what fell short, and which evidence caused the change. Unlike the other five phases of the grades 9–12 lesson, this one has no stated number of minutes.